A frontend engineer has built a polished chat screen with nothing behind it, while a colleague has an agent that can run code but no interface anyone can use. The README of the assistant-ui quickstart in Anthropic's claude-quickstarts repository describes this split: an agent app has two halves that never get built at the same time.

The chat UI wants a message array to render and callbacks to fire. assistant-ui supplies those primitives (composer, thread, tool cards, an approval gate) and asks you to bring the runtime. The agent wants a durable place to think, a sandbox to run code, and a loop that survives your tab closing. Claude Managed Agents supplies that session and asks you to bring the surface. In the README's words, "Each ships the half the other doesn't," which is why the quickstart pairs them.